If a test call through a Claude Enterprise MCP tunnel leaves no `request completed` line or an unexpected status, two logs help you find the failure point: `tunnel-client` and `mcp-proxy`, each for the past 15 minutes. From a Docker Compose deployment directory, run:

```bash
docker compose logs --since 15m tunnel-client
docker compose logs --since 15m mcp-proxy
```

For Helm, run the following, then run it again with `-c mcp-proxy`, using your own install name if it isn't `mcp-tunnel`:

```bash
kubectl -n mcp-tunnel logs -l app.kubernetes.io/component=gateway -c tunnel-client --prefix --tail=-1 --since=15m
```